**If Claude streaming is stable on `bedrock-runtime`, will my SSE reader work there unchanged?**

*I figured "stable" means the same wire format everywhere.*

Don't assume that. Streaming Claude messages is a stable feature on Amazon Bedrock's `bedrock-runtime` endpoint, but that endpoint does not stream plain server-sent events (SSE). A reader written for plain SSE therefore doesn't match what `bedrock-runtime` sends. Stable describes availability, and streaming has that status on these other platforms too:

- Claude API
- Amazon Bedrock
- Claude Platform on AWS
- Claude Models on Google Cloud (Anthropic managed)
- Claude Models on Google Cloud (Google managed)
- Microsoft Foundry

When you plan an AWS deployment, confirm whether your traffic goes to `bedrock-runtime` before reusing the parser.